"What will this cost us per month?" asks the owner of a craft brewery, whose nephew is building a beer-menu assistant. His spreadsheet has only two price cells, one for text in and one for text out.

Claude Sonnet 5.6 has five rates, each per million tokens (MTok):

- Input: $2
- Output: $10
- 5-minute prompt cache write: $2.50
- 1-hour prompt cache write: $4
- Prompt cache read: $0.10

He adds rows for the three caching rates. The $0.10 read price applies to Claude Sonnet 5.6, and cache read prices differ by model.

A month with 10 million uncached input tokens and 2 million output tokens comes to $20 plus $20, or $40. He also notes the Batch API, which discounts input and output by 50%. The same volume sent as batch requests would be $10 plus $10.